Extra time and tokens spent after a task is already complete can come from self-started review rounds, a behavior of Claude Sonnet 5.5 when effort is set to `xhigh` or `max`. The fix goes in the system prompt. Anthropic's guide Prompting Claude Sonnet 5.5 supplies text for this under "Thoroughness at `xhigh` and `max` effort", and including it keeps the model's additional work directed at the task.